**Batch actions and what they require of your loop**

"Batch action" is the browser use tool's term for several `tool_use` blocks arriving in one assistant turn. With `browser_toolset_20260801` declared on the Claude API, a turn may hold a single call or a sequence such as `left_click`, then `type`, then `key`. Because the count varies, the executor (your code that drives the browser) has to walk through all of `response.content` and handle each `tool_use` block it finds. In Python:

```python
for block in response.content:
    if block.type != "tool_use" or block.toolset_name != "browser":
        continue
    # run this call and record its result
```